Four access-denied errors showing up in CloudTrail after a customer-managed encryption key (CMEK) is verified, attached to a workspace, or viewed on claude.ai match what Anthropic expects. On Claude Platform and Claude Enterprise, every one of those actions prompts Anthropic to test the key, and four such errors per run are the normal output of that key check.